**The morning briefing as an agent's first job**

A morning briefing shared to the entire team is the starting task that Claude Academy suggests for a new AI agent on a human-agent team. It fits the checklist's advice to give the agent one visible job first. During the first few days, a person should review the briefing and give the agent feedback on how effective it is.